The Keel plugin for Claude, which builds and backtests strategies for Hyperliquid crypto perpetual futures, lists five tools whose names begin with `keel_backtest_`:

```
keel_backtest_run
keel_backtest_compare
keel_backtest_positions
keel_backtest_summarize
keel_backtest_watch
```

Keel's Claude marketplace listing says that backtests use real Hyperliquid history with fees and slippage, that runs can be compared side by side, and that backtest results do not predict future returns.